**When `inference_hooks_not_checked_reason` is absent**

`inference_hooks_not_checked_reason` explains why content was stored without an Inference hooks verdict on the Compliance API activities `claude_project_document_uploaded` and `claude_project_document_updated`. The field is left out when the content was checked, but that is only one cause of its absence. It is also missing in shadow mode, when the Inference hooks rollout percentage left the content out, where no check applies to the upload, and on records created before the field existed. An absent field therefore does not prove that a check ran.